# Worked Example: Checking a Backlog on Google Cloud (Anthropic Managed)

An operator suspects that work is piling up in an environment on Google Cloud (Anthropic managed). She calls Get Queue Statistics, the beta endpoint that reports on an environment's work queue. On this platform the URL names the project, the `global` location and the workspace, then continues after `/invoke` with the path `/v1/environments/{environment_id}/work/stats`. The bearer token comes from gcloud:

```bash
curl https://claude.googleapis.com/v1/projects/$ANTHROPIC_GOOGLE_CLOUD_PROJECT/locations/global/workspaces/$ANTHROPIC_GOOGLE_CLOUD_WORKSPACE_ID/invoke/v1/environments/$ENVIRONMENT_ID/work/stats \
    -H 'anthropic-version: 2026-10-21' \
    -H 'anthropic-beta: managed-agents-2026-04-01' \
    -H "Authorization: Bearer $(gcloud auth application-default print-access-token)"
```

Suppose the `BetaSelfHostedWorkQueueStats` object comes back with these illustrative values:

```json
{
  "depth": 40,
  "oldest_queued_at": "2026-11-02T09:15:00Z",
  "pending": 0,
  "type": "work_queue_stats",
  "workers_polling": 0
}
```

She starts with `depth`. The value 40 tells her that forty work items are waiting for pickup. With `pending` at 0, no item is in the polled-but-unacknowledged state.

Next comes `workers_polling`, the number of workers that polled for work within the last 30 seconds. A zero beside a backlog of forty suggests that the workers have stopped polling, but she does not settle on that conclusion yet. The count requires `worker_id` to be sent with poll requests, so she first verifies that her workers send it. Once that is confirmed, she can read the zero as a sign that no worker polled during the 30-second window. Her monitoring code also allows for null in this field, because `workers_polling` is typed as a number or null.